**I saw something about Anthropic and Google Cloud doing a live session on agents. When was it set for, and what's the format?**

That is the webinar "Build Agents with the Claude Platform on Google Cloud," which Anthropic and Google Cloud scheduled for November 17, 2026, from 10:00 to 11:00 AM PT. The plan for the hour had three parts: attendees would watch an agent come together step-by-step, see how setup and governance work in a Google Cloud project, and get their questions answered live in the chat. The featured speakers listed were Roy Arsan (Applied AI, Anthropic), Ivan Nardini (Developer Relations Engineer (AI/ML) at Google Cloud) and Esra Duygun (Machine Learning & AI Specialist at Google Cloud).